Suppose an application rewrites its `system` prompt on turn five, trims `tools` on turn six, and returns the model's thinking blocks with each Messages API request. On Claude Haiku 5.5 that design needs rework, as does editing earlier `messages`. A service that saves conversations under one account and replays them under another also needs a fix: each conversation goes back through the account that created it. For the mid-conversation edits, the pattern to adopt whenever thinking blocks are sent back is the append-only conversation.